**Q: My Claude Cowork drafts read like standard marketing copy. How do I get them to sound like our blog?**

Say in the prompt where your published posts live. The drafting skill already knows generic marketing register, so your real posts are what it needs as a reference. A line such as "Match the voice of our recent HubSpot posts" sends Claude to read those posts through the HubSpot connector, and it then mirrors their sentence length and structure. Add the connector first, because it is the link that lets Claude read your published blog. You control its permissions and access.